When a differentiated lesson is rendered as Word files, `.html` files are written next to them, yet those files are not to be linked or named in Claude's replies. Just one format term is allowed in the prose: "Word document". Both limits come from the Word-path instructions of k12-lesson-differentiation, Anthropic's skill for adapting a lesson into tiered versions, found in the GitHub repository anthropics/k12-teacher-skills.